**`inference_geo` (Claude Managed Agents)**

`inference_geo` is the Claude Managed Agents setting that chooses where inference runs, inference being the work a model does to process a request and produce its output. It can be set at either of two levels: per agent or per session. Anthropic covered `inference_geo` in the same August 7, 2026 announcement that introduced spend limits for sessions.